# How to import memory into Claude with the legacy memory experience

A small number of Claude Team and Enterprise organizations still run the legacy memory experience. You are on it if **Memory** appears under **Settings > Capabilities**, or if the updated Settings layout shows a setting named **Generate memory from chat history**. These steps bring memories from another AI provider into Claude through the built-in import flow, which works on the web and in Claude Desktop.

1. **Export from your current AI service.** Send that service a prompt asking it to list everything it remembers about you, and copy the answer. Anthropic supplies a recommended prompt for this purpose.
2. **Open the import flow in Claude.** You have two entry points. One is **Settings > Your Claude** (**Settings > Capabilities** in the older Settings layout), where you find the **Memory** section and select "Start import." The other is the home screen, where the "Import memory to Claude" card has a "Get started" button. The flow shows the recommended prompt and a text box for the results.
3. **Paste and import.** Put the exported text in the box and click "Add to memory."

After submission, Claude pulls out the key information and saves it as individual memory edits, which is the legacy experience's name for the separate items stored from an import. Click "Manage edits" to read through them.

Allow some time before checking the outcome. In the legacy experience, your updated memory shows up within 24 hours of the import completing. Memory imports are experimental and still being developed, so Claude may not always incorporate what you imported.